Eight developers at a hotel reservations company have piloted Claude Code for three months, and their manager wants it rolled out to the other sixty. The vice president who signs off has heard plenty of enthusiasm and is asking for a one-page report with measured usage.

The Claude Code Analytics API serves both halves of that request. Organizations can export its data to build executive dashboards and reports for management teams, and can use its metrics to justify and expand Claude Code adoption internally.

The manager's script calls `/v1/organizations/usage_report/claude_code` once for each day of the pilot, since a request returns metrics for the single day given in `starting_at`. Sessions, commits and pull requests show activity, and the estimated costs by Claude model show the spending. The calls require Admin API credentials, for example a Console Admin API key.